**Laying out a question and a retrieved chunk in one prompt**

Sending Claude both a user's question and a retrieved passage means fitting an instruction, the question and the passage into a single prompt. One layout opens with a line of instruction and wraps each of the other two parts in its own tags. The bracketed text below is a placeholder.

```
Answer the user's question about the financial document.

<user_question>
[the user's question]
</user_question>

<report>
[the retrieved chunk]
</report>
```

This arrangement, with `<user_question>` and `<report>` tags, is the sample final prompt for retrieval-augmented generation (RAG) in Claude Academy's "Building with the Claude API" course.